**Security review question: could tenant A make Claude API calls that get attributed to tenant B?** *Multi-tenant SaaS, one user profile per tenant.*

Yes, if your backend trusts a user profile ID that arrives from the client. A user profile is how Anthropic separates each end customer's traffic, and its `uprof_` ID travels in the `anthropic-user-profile-id` header. When that value is copied from something the client sends, one tenant can send requests under another tenant's profile.

Close the gap by resolving the ID on your side: identify the signed-in end customer, then read the `uprof_` ID from your own record for them. Never accept it from client input. Do the lookup and set the ID in one shared place, such as your gateway or your API client wrapper.